Requests to improve a Claude Code plugin skill often arrive just after someone has used it, while the context of its performance is fresh. Handling them follows a four-part loop: put the skill to work on real tasks, watch for struggles or inefficiencies, decide what should change in SKILL.md or the bundled resources, then make those changes and retest. This workflow is Step 6 (Iterate) of the skill creation process in the skill-development skill, which ships in Anthropic's plugin-dev plugin.